The bulk-create skill of the Canva plugin for Claude generates designs in bulk from spreadsheet data, using brand templates. It comes with a plan condition: the skill requires a Canva Enterprise plan. That is in addition to the plugin's general requirement of connecting to the Canva MCP server. An example prompt from the plugin's marketplace listing is "Bulk create designs from this spreadsheet using my brand template".